**Can I silence OpenTelemetry spans for just one Anthropic client in C#?**

*We have two `AnthropicClient` instances, and the one running a background job floods our traces. I figured the only fix was removing the SDK's source from our tracer provider. Is it really all or nothing?*

It isn't. The Anthropic C# SDK lets you turn spans off for one client by setting `OpenTelemetry = false` when you construct it:

```csharp
AnthropicClient client = new();
AnthropicClient quietClient = new() { OpenTelemetry = false };
```

Use `quietClient` for the background job's Claude API calls and `client` for the calls that you want traced. Leave `AddSource("com.anthropic.sdk.csharp*")` on your tracer provider, since that subscription is how the provider receives the SDK's spans from the other client.